A technology reporter has plenty of percentages about AI in security and wants stories of what happened at particular companies. Vega's Claude customer case study contains three, none naming the customer. At a leading cybersecurity company, Vega's cyber defense platform uncovered a live malware infection that signature-based tools had missed entirely. An investment banking firm ran a proof of value and then decided to replace its legacy SIEM, its security information and event management platform, with Vega's.

The third story concerns AI agents themselves. A Fortune 500 technology manufacturer brought Vega in to monitor a large-scale Claude Code deployment for AI agent-specific risks, such as prompt-based privilege escalation and unauthorized MCP installations. All three accounts are the case study's claims and should be attributed to it.